In the `/claim-chart` skill of Anthropic's litigation-legal plugin, matter workspaces are disabled by default for in-house users, and the skill then works from practice-level context. When workspaces are enabled but no matter is active, the skill tells Claude to ask the user either to say `practice-level` or to run:

```
/litigation-legal:matter-workspace switch <slug>
```

Claude is also told never to read another matter's files unless `Cross-matter context` is `on`.